# Test plan for a plugin uploader's error paths

This plan covers a tool that calls `POST /v1/organizations/plugins`, the Plugins API endpoint that creates an organization-owned plugin in a Claude Enterprise organization. Each case simulates a response and asserts the tool's next move.

| Simulated response | Meaning | Assert that the tool |
| --- | --- | --- |
| `413` | Body exceeds 200 MB | reports the size limit |
| `400` | Upload requirements broken, or the marketplace is Git-synchronized or holds 1,000 plugins | reports it, and for marketplace causes suggests another `manual` marketplace or a repository change |
| `403` | `marketplace_id` is a member's personal marketplace | asks for an organization-owned `manual` one |
| `404` | ID is not a marketplace of this organization | points to `GET /v1/organizations/plugin_marketplaces` |
| `409` `plugin_name_taken` | Name exists in that marketplace | first establishes whether an earlier attempt was stored |
| `409`, no `error_code` | Same-name upload to that marketplace under way, or an unlisted plugin has the name | backs off and retries, then asks for a new manifest `name` after more than a few minutes |
| `503` `registration_pending` | Plugin created, registration incomplete | sends no second create and uploads the same files as a version of `details.plugin_id` |
| Other `5xx` | Plugin might exist | finds out whether the upload was stored |

Three extra cases matter. For `plugin_name_taken`, simulate a `details.plugin_id` that someone else made, and then an absent one: both must lead to changing the manifest `name`, not to a version upload. Because the SDK can send a failed upload again by itself, test a conflict with the tool's own earlier attempt. Finally, with content scanning on, a success carries `content_scan.status` of `processing`, which the tool must not treat as a verdict.